**Can one tiny helper stay in `bin/`?**

*My plugin has a single launcher at `bin/run.sh`. Surely the restriction is about big binaries and not a ten-line script?*

File size makes no difference. The Claude Enterprise Plugins API allows no file at all under a top-level `bin/` directory, so `bin/run.sh` gets the upload refused with `400`, both when creating a plugin and when creating a version. Move the launcher, and any other executable, to another directory, then update whatever refers to its old path.

Plugins in a Git marketplace run into the same directory. A marketplace validation report lists such a plugin under `plugin_errors` with the code `marketplace_sync_bin_directory_not_allowed`, meaning a synchronization would skip it.